**Q: Is the canvas class in the Zoom Video SDK for Windows only for camera video? I figured screen share had its own canvas type.**

`IZoomVideoSDKCanvas` is described as the video/share canvas, so the one class covers both. That description comes from the Windows API reference in the partner-built Zoom plugin of Anthropic's knowledge-work-plugins repository, which groups the canvas with `IZoomVideoSDKShareAction` (a share action) and `IMonitorListBuilder` (a monitor list builder). A separate utility class, `IVideoSDKVector`, is the SDK's vector collection; methods such as `getRemoteUsers()` return it. Rendering a user's video through the canvas, where the SDK draws directly into your window, looks like this:

```cpp
IZoomVideoSDKCanvas* canvas = user->GetVideoCanvas();
canvas->subscribeWithView(hwnd, ZoomVideoSDKVideoAspect_PanAndScan, ZoomVideoSDKResolution_Auto);
```